**`inferenceBedrockBaseUrl` is origin-pinned**

`inferenceBedrockBaseUrl`, the Bedrock base URL key in Claude Desktop on 3P (Claude Desktop configured for third-party inference), is origin-pinned. A URL that a bootstrap server delivers for this key must share the origin of `bootstrapUrl`, or Claude Desktop drops it. Setting `bootstrapOidc` lifts the limit. The limit does not apply to a value set in an MDM profile, the local configuration file or the Enterprise Admin Console.